You can't stage an edit to a live Linked billing app (Claude Platform OAuth, beta) and have it appear only on approval. Say you rename the app: once the Claude Console saves the new name, it's in effect and customers see it, even though Anthropic hasn't reached a decision. The same holds for a new logo, homepage, or redirect URI. Time such a save for when you want it public. The status shown while Anthropic examines the saved change is **In review**.